**My agent's `version` in Terraform says 4 and I never set it. Where does the number come from, and which version do sessions run?**

The number reflects changes to the Claude Managed Agents agent. In the Anthropic Terraform provider, an agent's `version` attribute starts at 1. Every change to the agent publishes a new version, and the attribute increases with each apply that changes it. For agents, the resource type is `anthropic_beta_agent`, which calls a beta API.

The version that a session runs depends on what the session names. With only the agent's ID, it uses the latest version. With the ID plus a version, it stays on that version, which is how you keep a session fixed while later applies change the agent.